**I'm an agent juggling several closings at once, and I keep losing track of which ones need me. Am I right that the Qualia Connect plugin for Claude can show me that, along with where each order stands?**

Yes. The Qualia Connect plugin in the Claude marketplace connects your assistant to your Qualia Connect account, the place where real estate agents, lenders and other parties to a closing work with their title company. Its listing says that the connection lets you see which orders need attention. For any one order, you can then check three things: its status, its tasks and its messages. An agent with several closings could start by asking which orders need attention and then look at the status, tasks and messages of one of them.